GLG is a plugin listed in the Claude marketplace at claude.com/marketplace/plugins/glg. Its tagline reads "Expert intelligence, instantly in your workflow". According to the listing, the plugin gives users instant access to the world's largest expert network directly in Claude. The description of the network as the world's largest is the listing's own claim, and the page offers an "Add to Claude" link.